# Briefing: configuring Grafana notifications through the API

**Scope.** This briefing covers the endpoints that control Grafana alert notifications, as listed in the grafana-api skill's Grafana HTTP API reference (grafana plugin, anthropics/claude-tag-plugins). The configuration endpoints sit under `/api/v1/provisioning/`.

**Contact points.** Each contact point has a `uid`, a `name`, `settings` and a `type` such as `slack`, `email`, `pagerduty` or `webhook`. `GET` and `POST` on `/api/v1/provisioning/contact-points` list and create them, while `PUT` and `DELETE` on `/api/v1/provisioning/contact-points/{uid}` update and delete one.

**Routing.** The notification routing tree is read with `GET /api/v1/provisioning/policies` and written with `PUT` on that path.

**Mute timings.** These are time windows in which notifications are suppressed, handled by `GET` and `POST` on `/api/v1/provisioning/mute-timings`.

**Templates.** `GET /api/v1/provisioning/templates` lists notification message templates, and `PUT /api/v1/provisioning/templates/{name}` creates or updates one.

**First caution.** A `PUT` to the policies endpoint replaces the entire routing tree, so the tree should be fetched with `GET` beforehand.

**Second caution.** The Grafana UI refuses to edit resources created through the provisioning API, because they are flagged as provisioned. If humans should be able to edit the result in the UI, the provisioning POST or PUT needs this header:

```
X-Disable-Provenance: true
```

**Inspecting the Alertmanager.** Under `/api/alertmanager/{am}/api/v2/`, with `{am}` set to `grafana` or to an external Alertmanager datasource UID, `alerts/groups` shows alerts grouped per notification policy. The `status` path returns the Alertmanager config and version, and `alerts` lists active alerts with the parameters `filter`, `silenced`, `inhibited` and `active`.